**When an MCP server needs more than a bearer token in the Inspector CLI**

Some MCP servers call for sender-constrained tokens using DPoP, defined in RFC 9449. How the MCP Inspector CLI turns this on depends on where the server comes from. A catalog entry with `oauth.dpop` takes effect without any flag. An ad-hoc `--server-url` target has exactly one route, the `--dpop` flag, which lasts for that run. For a stored token sent with proofs, the working pair is `--stored-auth-only --dpop`. Pairing `--dpop` with `--use-stored-auth` is refused, since the latter supplies a plain bearer token.